Devon builds mobile games and hasn't updated his editor in months. He wanted the redesigned Claude Code chat panel that a friend showed him, so he ticked the box in VS Code's settings and reloaded the window. The panel looks exactly as it did before, and he has now toggled the box four times.

The box he ticked is **New Look** (`claudeCode.newLook`), the Claude Code VS Code extension setting that changes the design of the chat panel and the sessions list. When the box is checked and a reload doesn't change the design, the fix is to update.

Devon should update VS Code and also update the Claude Code extension. With the box still checked, he then runs **Developer: Reload Window** from the Command Palette again, in each window he has open.